**Claude Code went down the wrong path for the last few turns and edited a bunch of files. Is there some kind of undo?**

Yes: `/rewind`. It takes you back to an earlier point in the session, and you can roll back the conversation, the code, or both together. The same command has another use as well, which is summarizing the conversation starting from a message you select.

If `/rewind` doesn't stick in your memory, two aliases run the same command: `/undo` and `/checkpoint`. The second name comes from checkpointing, the Claude Code feature that this command belongs to.